`cancel_initiated_at` is a timestamp field on the `message_batch` object of Claude's Message Batches API. In this example response to a cancel call it is filled in, while `ended_at` and `results_url` remain `null`. The status is `canceling`, and `request_counts` still lists the two unfinished requests under `processing`.

```json
{
  "id": "msgbatch_013Zva2CMHLNnXjNJJKqJ2EF",
  "type": "message_batch",
  "processing_status": "canceling",
  "request_counts": {
    "processing": 2,
    "succeeded": 0,
    "errored": 0,
    "canceled": 0,
    "expired": 0
  },
  "ended_at": null,
  "created_at": "2024-09-24T18:37:24.100435Z",
  "expires_at": "2024-09-25T18:37:24.100435Z",
  "cancel_initiated_at": "2024-09-24T18:39:03.114875Z",
  "results_url": null
}
```